**Q: After my MCP client connects to an MCP server, what do they actually say to each other? I'd like to know which messages to learn first.**

They exchange specific message types that the Model Context Protocol (MCP) specification defines. Two request/result pairs are the main ones you will work with:

- `ListToolsRequest` / `ListToolsResult`: the client asks which tools the server provides and receives the complete list.
- `CallToolRequest` / `CallToolResult`: the client tells the server to run a particular tool with given arguments and receives the execution results.

In both pairs the MCP client sends the request and the MCP server sends the result. These two pairs cover a full tool-using exchange with Claude: the first finds out which tools can be offered to Claude, and the second runs the one Claude asks for.